Compare what reaches the developer's code when a Claude API agent acts in two ways. In one, the code gets a string such as `bash -c "curl -X POST ..."`, and any other action sent this way would also arrive as a string. In the other, it gets a call to `send_email` with typed arguments made for sending mail. The first is a bash call and the second is a dedicated tool call, and this difference in shape decides what the harness handling them is able to do.